The Adoption section of Claude's connector dashboard reports three measures for a connector published in the Claude connector directory: active users, total tool calls, and directory rank over time. Anthropic announced the dashboard as a public beta on June 8, 2026. Adoption sits alongside two other sections, Health and Usage by product, which together describe how the published connector performs across Claude products.